**A reviewer rejected my Go PR because it writes Managed Agents session files to `filepath.Join(outDir, f.Filename)`. What should the path use instead?**

Use `f.ID`. Your code did not pick that filename: the agent or whoever uploaded the file chose it. For that reason, files downloaded from a Managed Agents session (a beta feature in the Anthropic Go SDK) should be saved under their file ID. A directory per session keeps them organized.

```go
outDir := filepath.Join("session_files", session.ID)
if err := os.MkdirAll(outDir, 0o755); err != nil {
    panic(err)
}

// f is a listed session file, data is its downloaded bytes
if err := os.WriteFile(filepath.Join(outDir, f.ID), data, 0o644); err != nil {
    panic(err)
}
fmt.Printf("%s %q\n", f.ID, f.Filename)
```

`Filename` still appears in the final line, printed beside the ID, but it never becomes part of the path on disk.